Add file frame rules to your AI security server first, and only then have an Owner enable **Check files**. In the opposite order all files pass, because a correctly written server approves frames that it doesn't know. It does so for a reason: error responses are webhook failures, and a sustained run of them trips the circuit breaker and halts enforcement. Inference hooks, offered only to Claude Enterprise organizations, therefore call for `{"action": "allow"}` whenever the top-level `type` is an unrecognized event type.